**Q: We run through Claude Platform on AWS. Do I still post review case responses to api.anthropic.com with a bearer token?**

On Claude Platform on AWS, the beta Respond to Review Case endpoint uses a regional AWS host, and the curl request authenticates with SigV4 signing and AWS credentials:

```bash
curl https://aws-external-anthropic.$AWS_REGION.api.aws/v1/compliance/review/cases/$CASE_ID/respond \
    -H 'Content-Type: application/json' \
    -H 'anthropic-version: 2026-10-21' \
    --aws-sigv4 "aws:amz:$AWS_REGION:aws-external-anthropic" \
    --user "$AWS_ACCESS_KEY_ID:$AWS_SECRET_ACCESS_KEY" \
    -H "x-amz-security-token: $AWS_SESSION_TOKEN" \
    -H "anthropic-workspace-id: $ANTHROPIC_AWS_WORKSPACE_ID" \
    -d '{
          "determination": "no_violation"
        }'
```

Your access key pair goes in `--user`, the session token in `x-amz-security-token`, and the workspace ID in `anthropic-workspace-id`. `$CASE_ID` is the compliance review case's ID (`rvc_...`). The response closes the case, and a closed case can't be reopened.